Before a factory can use the Claude for Manufacturing plugin well, the plugin has to learn which systems that one plant runs, what its exported files look like and how its clocks line up. That first-run work covers an interview about ERP, CAD, CMMS and document systems, tests of the four supported connectors, a bulk intake of plant documents that removes questions they already answer, a profile of the export folder, and a time interview checked for clock skew. The skill that does it is `onboarding`, found in the anthropics/claude-plugins-official repository.